**Testing a whole bundle from the terminal**

Mei maintains a package for her analytics team that contains three sets of Claude instructions plus a connection to an outside service. Testing each piece separately doesn't tell her whether the package as a whole improves Claude's work.

Her package is a plugin, which lets several skills, or a skill plus the connector it uses, be installed together. A skill is a folder with a `SKILL.md` file of instructions. When a skill is part of a plugin, the whole plugin can be tested from the Claude Code command line with this command:

```bash
claude plugin eval
```

Mei writes the eval cases herself. The command grades them and compares against a run without the plugin. It differs from `claude plugin validate ./my-plugin`, which reports a `SKILL.md` whose frontmatter doesn't parse and prints `✔ Validation passed` when the plugin passes.